An escape-room venue's PHP site lets Claude look up a room's details. The lookup produces an array, and the developer isn't sure how to describe the arguments or return that array.

For the PHP SDK's tool runner (beta), which runs tools on Claude's request, `input_schema` is a hand-written array: `'type' => 'object'`, a `'properties'` map whose entries have a `type` and may add `description` or `enum`, and a `'required'` list. The `run` closure returns a string, so structured data goes through `json_encode`, and a number gets a `(string)` cast.

```php
$getRoom = new BetaRunnableTool(
    definition: [
        'name' => 'get_room',
        'description' => 'Get details for an escape room.',
        'input_schema' => [
            'type' => 'object',
            'properties' => [
                'room' => ['type' => 'string', 'description' => 'Room name'],
                'level' => ['type' => 'string', 'enum' => ['easy', 'hard']],
            ],
            'required' => ['room'],
        ],
    ],
    run: fn (array $input): string => json_encode(['minutes' => 60]),
);
```